Marta runs customer support for a furniture retailer, and her team's chat assistant was built on Voiceflow. She already does much of her writing and planning in Claude, and she wants Claude to help her work on that assistant instead of switching between two tools all afternoon.

The Claude plugin marketplace on claude.com lists a plugin called Voiceflow for this purpose. Its listing describes it in one line: "Connect to Voiceflow, then build and improve agents with shared product guidance." It fits Marta's need because it links Claude to Voiceflow and brings product guidance for the agent work that follows.

To get it, she opens the listing at claude.com/marketplace/plugins/voiceflow and chooses "Add to Claude." The plugin includes two connectors and six skills, which cover building, debugging, environments, evaluations and functions.